**Finance asked whether our agents on Amazon Bedrock make any model requests beyond the agent's own turns. We never configured tool permissions, if that matters.**

It matters, and they can. With no permission policy set, the agent toolset (built-in tools) and MCP toolsets in Claude Managed Agents on Amazon Bedrock (beta) get `auto` where it's available. Under `auto`, a call can run, wait for approval or be denied, and the service can send extra model requests to evaluate a tool call.

AWS operates and bills the service on Bedrock, and the Charges section of AWS's guide to Claude Managed Agents explains how those requests are charged. To confirm that your toolsets are on `auto`, read `default_config.permission_policy` in the response when you create or update the agent.